**Q: The deprecation notice about our `ask-session` value is gone from Claude Desktop. Does that mean it's accepted again?**

No. It stopped being accepted on October 7, 2026. For third-party (3P) deployments, Claude Desktop v2.37337.1 (2026-10-13) removed the deprecation notices as a breaking change, and such a value is now reported like any other invalid value. The spellings affected were:

- header maps written as a string or list
- `inferenceGatewayAuthScheme: "auto"`
- the `ask-session` permission value
- older `managedMcpServers` entry forms
- the `orgPluginSettings` record form

The replacements are listed in the Claude Desktop release notes for v1.40609.0.